When messages in Zoom Team Chat should show up as sent by a user, the integration authenticates through User OAuth with `authorization_code` and calls endpoints under `/v2/chat/users/...`. Those endpoints belong to the Team Chat API. The Zoom plugin for Claude, published in Anthropic's knowledge-work-plugins GitHub repository, calls this combination the user type in its Team Chat get-started guide and sets it apart from the bot type.